`event_start` and `event_delta` are the two event types that the Python reconnect loop for a Claude Managed Agents stream (beta) passes over first. Delta previews, which render text during generation, aren't enabled on that connection. The type check comes ahead of any read of `event.id`. In this excerpt, `stream` is the newly opened stream and `seen_event_ids` is the set of IDs taken from the session's event history.

```python
for event in stream:
    if event.type == "event_start" or event.type == "event_delta":
        # Delta previews aren't enabled on this connection.
        continue
    if event.id in seen_event_ids:
        continue
    seen_event_ids.add(event.id)
```